The `ncr-writeup` skill in Anthropic's Claude for Manufacturing plugin gives Claude this instruction about the suspect quantity: "Never narrow the scope to make the number look better." Its reference identifies that narrowing as the failure that turns a contained problem into a recall, and as the failure the `scope_reasoning` and `traceability_complete` fields exist to prevent. It adds that a widened scope with an honest explanation is a defensible position, while a narrow one built on traceability nobody has is not.